Chloe operates a tutoring platform built on Claude in Ruby. She keeps a record for each end user, and a cron job polls every hour to see whether any user's standing has changed. She would like to be notified instead.

User Profiles fit this need, and they became generally available in the Anthropic Ruby SDK in version 1.81.0 (2026-10-20). Version 1.82.0, released the same day, added organization webhook endpoints and user profile enforcement events. Version 2.1.0 (2026-10-21) added enforcement status, enforcement actions and a filter to user profiles. Version 2.7.0 (2026-11-09) added the `user_profile.program_status_updated` webhook event and accepted it on organization webhook endpoints.

On 2.7.0 or later, Chloe can set up an organization webhook endpoint for the enforcement events and for `user_profile.program_status_updated`, then read a profile's enforcement status and actions when an event arrives.